**Q: What's the one-line rule behind the Parameter Fixation Strategy in the Bio-Research plugin?**

"Fix one parameter; let the others float." That is the stated core principle of the Parameter Fixation Strategy, part of the scientific-problem-selection skill in Anthropic's Bio-Research plugin. Parameters are the choices that define a research project, such as system, method and application. The reasoning is presented as a paradox: fixing too many of them makes a project brittle, while fixing too few causes paralysis. The skill's way out is to fix one parameter thoughtfully and leave the rest open to change, on the view that "constraints engender creativity."